Working from a train on a small MacBook, Grace needs more room to read the conversation, but the simulated phone takes up a large share of the window. She leaves it open out of fear that hiding it would interrupt Claude's test run.

She can hide it safely. Claude can still use the device whether the iOS Simulator pane in Claude Code Desktop (public beta, macOS) is minimized or closed. Minimizing keeps the device in view at a small size. Closing the pane, from either its full-size or minimized form, leaves the device attached and running.

The exception is long inactivity: a device that goes unused long enough can shut down. To see the device again after closing the pane, she selects **iOS Simulator** in the session's title bar or side panel.